**Finance wants a cost forecast before our agentic coding tool adopts Claude Fable 5.2 at `max` effort. Can I just apply the new token prices to our Claude Fable 5.1 usage?**

That estimate can miss a cost source: subagents, meaning extra agents that the model starts during a session. In an agentic coding product running at higher effort levels such as `xhigh` and `max`, Anthropic observed Claude Fable 5.2 launching subagents to review its own work. On the same tasks, Claude Fable 5.1 didn't do this, so your existing usage numbers may not include that work.

Subagents can make up a large part of what a session costs. Measure real sessions on `claude-fable-5-2` at the effort level you plan to ship, and base the forecast on those.